Deleting the `X-Api-Key` header was once the companion step when a Go client holding an API key had to send one Claude API call with a token. After the move to Go SDK v2 and API version `2026-10-21`, that `option.WithHeaderDel("X-Api-Key")` argument can be dropped. Any credential option supplied with a request stands in for the client's credential on that request, so the token needs just `option.WithAuthToken`.

```go
// v1
client.Messages.New(ctx, params, option.WithAuthToken(token), option.WithHeaderDel("X-Api-Key"))

// v2
client.Messages.New(ctx, params, option.WithAuthToken(token))
```